The Fast Decision Tree in the RTMS 5-Minute Preflight Runbook, from the partner-built Zoom plugin in anthropics/knowledge-work-plugins, has entries for authentication trouble and for a quiet frontend in Zoom RTMS integrations. Handshake or auth errors point to a wrong credential pair or a wrong session ID field. A frontend that appears idle points to the backend bridge not being connected, and the runbook states that this is not an RTMS source issue.